A newsroom's headline assistant calls Claude Fable 5.1 on Amazon Bedrock through `AnthropicBedrockMantle`, the Python SDK client for the `bedrock-mantle` endpoint. An editor hears about Claude Fable 5.2, and the developer is about to bump the last digit of the model ID.

That edit targets the wrong endpoint. Amazon Bedrock has two endpoints for Claude: `bedrock-mantle`, which serves the Messages API at `/anthropic/v1/messages`, and `bedrock-runtime`, home of the `InvokeModel` and `Converse` APIs. Their model lists differ. Claude Fable 5.2 and Claude Mythos 5.2 are served on `bedrock-runtime` alone, so adopting Claude Fable 5.2 means calling that endpoint.

Whenever a model is missing from the `bedrock-mantle` list, the `bedrock-runtime` models are the next place to look. AWS shows the endpoint for each model on its "Endpoint availability by models" page: `https://docs.aws.amazon.com/bedrock/latest/userguide/models-endpoint-availability.html`.